A `type` of `model_changed` tells the developer that the request's `model` value is not the one used by the previous request. It appears in `cache_miss_reason`, the result object of Claude API cache diagnostics. Common sources are a router, an A/B test or a fallback that picked another model for this turn. Since the prompt cache is kept per model, the remedy is to hold the model constant for the whole cached conversation.